A small team runs a bug-fixing agent on a shared development machine using Docker Compose. One developer stopped the stack on Friday, assuming that this cleaned up, and on Monday a colleague could still browse the agent's checkout of a private repository.

Both observations match how self-hosted Claude Managed Agents works on Docker Compose. Each session's `/workspace` files stay in a volume on the Docker host until the stack removes that volume, and a stopped stack removes no volumes. Stopping on Friday left the files in place.

Everyone in the host's `docker` group can read those files, including clones of private repositories. The team should check who belongs to that group on the machine, since each member can read the session workspaces, and shouldn't count on stopping the stack to clear them.